# Tool calls and tool output in Claude Agent SDK todo tracking

A tool call in a Claude Agent SDK session reaches the application in two parts. The request is a `tool_use` block inside an assistant message. The outcome is a `tool_result` block inside a user message, and Claude Code attaches the tool's structured output to that same user message in a field named `tool_use_result`.

A live progress display depends on both parts. An application that keeps such a display, instead of logging events one by one, can use a `TaskTracker` class. It follows `TaskCreate` and `TaskUpdate` calls in the assistant stream, holds tasks in a map keyed by task ID, and rerenders its summary whenever something changes. In TypeScript the class routes the two message types from `query()` to separate handlers, checking that user content is an array first:

```typescript
if (message.type === "assistant") {
  for (const block of message.message.content) {
    if (block.type === "tool_use") this.handleToolUse(block);
  }
}
if (message.type === "user" && Array.isArray(message.message.content)) {
  for (const block of message.message.content) {
    if (block.type === "tool_result") this.handleToolResult(block, message.tool_use_result);
  }
}
```

`TaskCreate` and `TaskUpdate` are two of the four Task tools. The other two let Claude read the list: `TaskList` returns the todos, and `TaskGet` returns the full details of a single task.

These tools are not present in every session. Claude Code v2.1.268 and later, bundled in the TypeScript Agent SDK from v0.3.268, provides them by default only on Claude Opus 4.7, Claude Sonnet 4.6, Claude Haiku 4.5 and earlier models. On any other model the application opts in, for example with `CLAUDE_CODE_ENABLE_TODO_TOOLS=1` in `env`. Setting `CLAUDE_CODE_ENABLE_TASKS=0` replaces the four Task tools with `TodoWrite`.